# `bundle_id` in Claude Tag Detach Bundle

`bundle_id` is a path parameter of Detach Bundle, the Claude API's beta Claude Tag endpoint for detaching a Bundle from a Slack channel or Slack workspace. Its type is string, and it holds the Bundle's identifier, which starts with `capp_`. It goes directly after `bundles/` in the path `/v1/organizations/claude_tag/bundles/{bundle_id}/targets/{target_id}`.